A software tester likes to read the full list of what an add-on exposes before she installs it. She holds an account with Public and is weighing whether to link it to Claude. The Public Holdings connector in the Claude marketplace lists 24 tools, which are the named operations that the connector makes available to Claude. The names follow a clear pattern. One tool, `check_setup`, stands apart. The other 23 all begin with `get_`, running alphabetically from `get_accounts` and `get_all_instruments` through `get_portfolio` and `get_quotes` to `get_tax_lots_for_symbol`. Counting `check_setup` together with the 23 `get_` tools gives her the total of 24 for Public Holdings.